Migration from Claude Opus 4.6 to Claude Opus 5.6 changes two behaviors and leaves two limits alone. Adaptive thinking, where the model decides how much to think, is always on in Claude Opus 5.6. The effort parameter, which steers that thinking, defaults to `medium` on the Claude API, whereas Claude Opus 4.6 defaults to `high`. The unchanged limits are the 1M-token context window and the 128K max output of the synchronous Messages API.